One Fable, one Opus, one Sonnet, and one Haiku model make up a short list: Claude Fable 5.1, Claude Opus 5.5, Claude Sonnet 5.5, and Claude Haiku 5.5. No 5.6 version, no Claude Fable 5.2, and no Claude Mythos model appears on it. The list gives the models whose Messages API requests have preserved thinking, the rules for reusing thinking blocks from previous turns, on Amazon Bedrock. It does not describe Amazon Bedrock (bedrock-runtime), whose coverage is wider.